**Q: So when I ask the finished multi-document system a question, what happens, and how do I get the answer text out?**

Two choices happen in sequence. In the Claude Cookbook recipe "Multi-document agents" (published March 2, 2024), which uses LlamaIndex in Python with Claude Opus 5.5, the top-level `query_engine` first selects one document's ReAct agent. That agent then picks `vector_tool` (specific context) or `summary_tool` (summarization), depending on the query.

```python
from IPython.display import HTML, display

response = query_engine.query("What is the population of Toronto?")
display(HTML(f'<p style="font-size:20px">{response.response}</p>'))
```

In the recipe's run, this query logs `Retrieval entering Toronto: ReActAgent`, followed by `Action: vector_tool`, and the agent answers that Toronto's 2021 population was 2,794,356. The answer text is in `response.response`.